**Q: Our eval runner for a Claude app reruns any case that fails. If a case fails once and then passes, I've always counted it as a pass. Is that right for hill-climbing?**

The default goes the other way. When you hill-climb, meaning you iteratively change the app and rerun a fixed eval, score strictly per attempt. A case that passed only on retry counts as a fail.

The app's owner can decide otherwise, but counting retry passes should be an explicit decision rather than something inherited from the runner's behavior. The `/claude-api hillclimb` flow asks at the start whether your runner retries failed cases, so check how yours behaves and settle the scoring rule before you take a baseline.